After an hour of digging, a network engineer finds that an outage came from somewhere other than where the team's bot had pointed. He doesn't want the next person on call to be misled in the same way.

According to `ONBOARD.md` in Anthropic's oncall-kit, he should say in the incident thread that the diagnosis was wrong and share what he found. The Claude on-call agent then logs the correction. If the mistake exposes a gap in a playbook, one of the markdown files that drive the agent's behavior, the agent proposes a playbook fix as a pull request for a human to review. That second step depends on there being such a gap.